# Risk register: Client ID Metadata Documents in MCP

Two security risks from SEP-991 are recorded here. That Model Context Protocol (MCP) proposal, created 2025-07-07 and now Final and kept as a historical record, lets a client use the HTTPS URL of a JSON metadata document as its OAuth `client_id`.

## Risk A: Server Side Request Forgery (SSRF)

**Exposure:** the authorization server accepts a URL from a client it does not know and then requests it. A hostile client could aim that request at something other than metadata, such as a private administration endpoint reachable by the server.

**Control:** validate both the URL and the IPs it resolves to before starting the fetch.

**Owner:** the authorization server.

**Outcome:** the proposal describes this risk as preventable through that validation.

## Risk B: localhost URL impersonation

**Exposure:** an attacker poses as a legitimate client on the local port it uses and takes the authorization code.

**Control 1, platform attestation:** a developer-run backend consumes iOS DeviceCheck or Android Play Integrity signatures and hands back a JWT (JSON Web Token). That token serves as `private_key_jwt` authentication for the `token_endpoint_auth_method`. The drawback is availability, because these attestations are not offered everywhere.

**Control 2, developer-signed tokens:** JWKS (a JSON Web Key Set) combined with short-lived JWTs, signed by a server-side component the client developer hosts. No platform attestation is needed, and the client's standard login flow is one way to attest identity.

**Owner:** the client developer, for both controls.

**Outcome:** control 2 raises the attacker's cost and lowers the risk of credential compromise and replay. Residual risk remains, since requests could be proxied to the real client's signing endpoint.